**Q: From what I've seen, Zoom Scribe is batch-only: you create a job and check on it later. There's no synchronous call, is there?**

There is one. The Zoom AI Services API has `POST /aiservices/scribe/transcribe`, summarized as "Scribe (Synchronous)" with the operation ID `createFastAsr`. It is listed in the AI Services reference of the Zoom plugin, a partner-built Claude plugin in Anthropic's knowledge-work-plugins repository. Most of the API does concern batches: of the 6 Scribe operations, the other five sit under `/aiservices/scribe/jobs` and handle batch jobs. Those five are `submitBatchAsr`, `listBatchJobs`, `getBatchJobStatus`, `cancelBatchJob` and `listBatchJobFiles`. For guidance on mode selection, the reference directs readers to the plugin's `scribe` skill.